**I want to add a size check for our Agent Skills to code review. What threshold makes sense, and what should authors do when they near it?**

Use 500 lines. For optimal performance, the body of `SKILL.md`, the Markdown instructions below the YAML frontmatter, should stay under 500 lines. Have reviewers flag files as they approach that number, because that is the point at which content should be split into separate files. The author moves detailed material, such as a form-filling guide or an API reference, into its own file and leaves a pointer to it in `SKILL.md`. Claude loads those bundled files only when needed, whereas every token in a loaded `SKILL.md` competes with conversation history and other context.